**I produce a small online show and I keep hearing about Zoom's Layers API. What does it actually let an app do?**

The Zoom Layers API lets an app take over a meeting's video display and arrange it as a custom layout. That description comes from the Immersive Experiences guide in the Zoom plugin, a partner-built Claude plugin in Anthropic's knowledge-work-plugins repository. The guide names five kinds of layout as examples: podcast formats, talk shows, classrooms, game shows and branded meeting experiences. For a show like yours, the custom layout takes the place of the standard Zoom gallery view, so the app decides where people appear on screen.